**The bridge contract between JavaScript and native code in Zoom's Virtual Agent samples**

To connect JavaScript with native Android or iOS code, Zoom's Virtual Agent sample apps follow a bridge contract built on two handlers. The partner-built Zoom plugin for Claude reports this in the samples validation of its virtual-agent skill, which covered zoom/virtual-assistant-android-sample and zoom/virtual-assistant-iOS-sample. Both handlers sit on the `native` property of the `window.zoomCampaignSdk` object, and their full names are:

```
window.zoomCampaignSdk.native.commonHandler
window.zoomCampaignSdk.native.exitHandler
```